**I return error text in `content`, and that's it. Am I missing a flag?**

*My memory tool handler sends failures back in the same shape as successes.*

You are missing `is_error`. With Claude's memory tool, your application answers each request with a `tool_result` block. For a failed command, set `is_error` to `true` on that block and put the message in `content`:

```json
{
  "type": "tool_result",
  "tool_use_id": "toolu_01C4D5E6F7G8H9I0J1K2L3M4",
  "content": "Error: The path /memories/notes.txt does not exist",
  "is_error": true
}
```

The flag marks the result as an error, and the text says what went wrong. Each memory command has its own documented messages. The wording shown here is what `insert` and `delete` return for a missing path.